**Q: Exact permission names for the Messages API routes on Anthropic-managed Claude in Google Cloud, and which roles have them?**

Claude Models on Google Cloud (Anthropic managed) has two Messages routes, each with its own IAM permission:

| Route | Permission |
| --- | --- |
| `POST /v1/messages` | `messages.create` |
| `POST /v1/messages/count_tokens` | `messages.countTokens` |

Claude Admin (`roles/claude.admin`) and Claude User (`roles/claude.user`) include both. Claude Viewer (`roles/claude.viewer`) includes neither, since it holds only `get` and `list` permissions. The two are independent: `messages.create` authorizes sending a message but not counting tokens, and `messages.countTokens` authorizes counting but not sending. A caller missing the permission for either route gets an HTTP 403 error from Google Cloud.